`GET /v1/organizations/plugins/{plugin_id}/versions` lists a plugin's version history in the Plugins API for Claude Enterprise. If the organization's customer-managed encryption key is unavailable, this list normally still succeeds, as do the API's other reads and lists. The difference shows in the body: `display_name`, `description`, `manifest_version`, `release_notes`, and `components` are `null`, because they are encrypted with that key. All remaining fields come back as usual. A `503` is also possible for these requests.